To make the anthropics/commerce-agents demos use the client's credential chain, `run_demo.py --federated` sets `COMMERCE_DEMO_AUTH` to `sdk`, a value that skips the `.env` files and clears the key variables. Without that setting, chat credentials follow an order of precedence: the environment ranks first, the vertical's `<vertical>/.env` second, and the `.env` at the repository root last. If no key is set, the demos fall back to the client credential chain. The key variables involved are `ANTHROPIC_API_KEY` and `ANTHROPIC_AUTH_TOKEN`.